Each month a marketing analyst exports tickets from Zendesk, downloads interview notes from Google Drive and uploads everything to Claude to refresh her customer personas. Within days the numbers are out of date again. The cause is that uploaded files give Claude only a snapshot of the data at one moment. Connectors, which link Claude to outside tools, solve this. If she adds connectors for the places her data lives, such as Google Drive for interviews, Zendesk for support tickets or Intercom for feedback, Claude can pull the data directly. Her personas then reflect current information, and she no longer has to export and upload files by hand each time.